At 2 p.m., the Owner of a marketing agency's Claude for Teams organization saved a new permission rule for Claude Code. Ten minutes later a web developer, deep in a session that began that morning, reports that nothing has changed, and the Owner wonders whether the save failed.

Delivery timing can account for the delay. Claude Code fetches server-managed settings, the central configuration saved under **Organization settings > Claude Code > Managed settings**, from Anthropic's servers at startup. It then refreshes them hourly during the session. After a change is saved, each client receives it on its next startup or its next hourly polling cycle, so a session that is already running may lag. The developer can wait for the hourly refresh or restart Claude Code. After a restart, running `/permissions` shows the effective permission rules and confirms that the new one is active.